**Default and removal of `tools.custom.permission_policy`**

`tools.custom.permission_policy` sets the permission policy of a custom tool in the `anthropic_beta_agent` resource of the Anthropic Terraform provider, and it defaults to `always_allow`. Removing the attribute resets it to that default, except on Amazon Bedrock. On Amazon Bedrock, removing it keeps the current value, but editing or moving the list entry can reset it.

```terraform
custom = {
  name              = "lookup_order"
  permission_policy = { always_allow = {} }
}
```